Will an existing observability tool understand Claude's trace data? Two things answer that. First, the Claude API and the Anthropic SDK trace with a vendor-neutral standard that most observability platforms support: OpenTelemetry. Second, the attributes they use come from a shared set, so any platform supporting that set can recognize the spans (single steps such as a model request) with no additional setup. The set is the GenAI semantic conventions.